# Why a general retry policy is unsafe for Linked billing refreshes

Repeating a failed request several times with growing delays suits many APIs. It's dangerous for an OAuth refresh in Linked billing, a feature of the Claude Platform OAuth beta, because each refresh at `auth.claude.com` replaces the refresh token that it received.

The server does allow one recovery. If the replaced token arrives again within 30 seconds, the first such arrival returns a new pair of tokens and revokes the pair that the app never received. There is an exception: a token that was under 30 seconds old when it was replaced gets `invalid_grant`. Further arrivals inside the window get `invalid_grant` too. In both cases the connection, which is the record tying the customer's organization to your user profile, survives.

A delayed retry can land past the cutoff. After 30 seconds the replaced token gets `invalid_grant` and ends the connection. All tokens are revoked, the customer shows as **Unlinked**, and billing them is impossible until they link again.

For that reason, an uncertain outcome gets exactly one more send, right away. Uncertain means a network drop after the request went out, or a `5xx` that isn't a `503` refusal. The app can't see when the replacement happened, so it measures from its first send and leaves room for delivery. Anthropic's Python sample sets these limits:

```python
import httpx2  # comes with the Anthropic SDK

REFRESH_MARGIN_SECONDS = 600
REQUEST_TIMEOUT = httpx2.Timeout(10, connect=2)
SECOND_REQUEST_DEADLINE_SECONDS = 4  # keep this under the 10-second read timeout
```

The 4-second deadline lets the second request arrive in time. Because it's shorter than the 10-second wait for an answer, a request that timed out is never repeated. The 600-second margin means that a refresh happens when under 10 minutes remain, so the function must run for each customer more often than that.